**Say an exploit shows up after an MCP feature's deprecation proposal was already finalized. How does the faster removal get signed off, and where does it get recorded?**

Shortening the deprecation window of a Model Context Protocol (MCP) specification feature needs approval from the Core Maintainers under the MCP governance decision process. Where the approval is recorded depends on timing. It normally goes in the deprecation Specification Enhancement Proposal (SEP) itself. In your case the risk surfaced after that SEP reached Final, so the approval is recorded in a short expedited-removal SEP that references the original. The exploit must amount to an active security risk with no in-place mitigation, and the new window must still give at least ninety days from Deprecated to earliest removal.